The job-post-builder skill in Anthropic's Small Business plugin captures the offer delivery preference in Phase 1, its role intake, so that the right Phase 5 and 6 path is clear before any writing starts. There are two options. With "Send via DocuSign", the skill opens DocuSign in Chrome, uploads the offer letter, sets up the envelope and saves a draft for review before sending. With "Word doc only", it saves the letter as a `.docx` and stops, and the user handles routing.